The manager of a small academic lab has been asked to set up Claude for eight scientists. One needs connections to outside research databases, another needs analysis routines, and he would rather not hunt down each piece separately.

The Bio Research plugin for Claude bundles these pieces. It consolidates 10 MCP server integrations and 6 analysis skills into a single package for life science researchers. An MCP server integration is a connection to an outside tool or database, and a skill here is a packaged analysis capability. Because both kinds arrive together, adding one plugin covers literature search, drug target databases and clinical trial registries as well as analysis workflows such as single-cell RNA-seq quality control. The manager finds it on the Bio Research page of the Claude marketplace, where the button reads "Add to Claude".